Finding Jira Cloud projects page by page, including ones that are archived or deleted, is done with a `status` filter of `live`, `archived` or `deleted`. The same call also takes `query`, `typeKey`, `categoryId`, `orderBy` and `expand`, and each page comes back in the shape `{values,startAt,maxResults,total,isLast}`. The endpoint is `GET /rest/api/3/project/search`, listed in the Jira API reference that ships with the jira-api skill in Anthropic's claude-tag-plugins repository.

```
GET /rest/api/3/project/search?status=live
```